"Widget action" is a Control Center control that runs the main action of a custom widget made by Claude in Claude for iOS, such as logging a glass of water. To add it, open Control Center, tap "+," tap "Add a Control," choose "Widget action" under Claude, and choose the widget. The control can also serve as a Lock Screen button or be used with the Action button. Not every widget has a control; ask Claude to add one if it's missing. Custom widgets are in beta on the Pro, Max, and Ultra plans.